The lightest-structure guideline in `/claude-api hillclimb` says to pick the simplest division of an eval's prompt set that still yields a held-out score worth trusting, meaning a score from cases the transcript-reading analyzer never saw. Case count drives the choice for the Claude app being tuned. The default is a train/test split. A small set is left unsplit and its scores are labelled directional. A large set of about 150 or more cases may optionally add a validation slice, though for most evals the extra bookkeeping isn't worth it.